To fetch its token, an Android app built on the Zoom Video SDK needs a URL to call, and that URL comes from the backend deployment config of whoever builds the app. In the Video SDK Android reference of the partner-built Zoom plugin (part of Anthropic's knowledge-work-plugins repository), the variable that carries this token fetch URL is `VIDEO_SDK_TOKEN_ENDPOINT`, and it is marked as required.